**`client.beta.webhooks` in the Anthropic TypeScript SDK**

`client.beta.webhooks` is the beta Webhooks resource of the Anthropic TypeScript SDK, and it has two methods: `parseUnverified` and `unwrap`. Each takes a `body` argument. The SDK's method listing gives both a return type of `void` and pairs neither with an HTTP verb or path, which sets them apart from methods such as `client.beta.files.list`, mapped to GET /v1/files. In the signatures below, `client` is the SDK client.

```text
client.beta.webhooks.parseUnverified(body) -> void
client.beta.webhooks.unwrap(body) -> void
```